**We used the `/claude-api` skill's cost checklist back when we had no eval. Now we have one and are starting a hillclimb. Keep following the checklist?**

Switch over. The skill covers the goal of a cheaper Claude app in two ways. The cost-optimization checklist is meant for when there is no eval. The cost hillclimb guide takes the general loop (run the eval, read failures, change something, run again) and narrows it to a cost objective. It adds three things: a lever search order, pre-registered adoption gates and cost-specific stopping rules.

Inside a hillclimb loop, the cost hillclimb guide is the one that applies, and it should be read before rounds are planned. This holds when reducing cost is the goal itself, as opposed to a budget ceiling on the loop.